An admin script that loops over every plugin in a Claude Enterprise organization and asks for access rules will get `404` on some of them. Those may be member-owned plugins, where access takes the form of shares, readable at `GET /v1/organizations/plugins/{plugin_id}/shares`. Only organization-owned plugins have access controlled organization-wide or group by group, and the Plugins API calls that mechanism installation settings. The API is limited to Claude Enterprise; Claude Console organizations and organizations with HIPAA readiness enabled cannot use it.